**Q: So we use a tool that isn't among the connectors growth-pulse names. Are we out of luck, or is there a way to bring it in?**

There is a way. The growth-pulse skill in Anthropic's Small Business plugin describes its named connectors as "the tested paths, not a wall." When an owner wants the flow to use a tool that isn't connected or listed, Claude is to offer `build-connector`. It checks the connector directory first and otherwise connects through Zapier; it never hand-builds against a raw API. Once the connection exists, the tool joins growth-pulse like any other optional connector and is subject to the same approval gates.